**`OnOriginalLanguageReceived` and `OnError`**

`OnOriginalLanguageReceived` and `OnError` are two handlers of the `TranscriptionManager` class in the partner-built Zoom plugin's Windows Video SDK example (Anthropic's knowledge-work-plugins repository). The first deals with the original-language message, meaning the caption before translation. The second takes two `ILiveTranscriptionLanguage*` arguments, the spoken language and the transcript language, and logs their names.

```cpp
void OnOriginalLanguageReceived(ILiveTranscriptionMessageInfo* info);
void OnError(ILiveTranscriptionLanguage* spoken, 
             ILiveTranscriptionLanguage* transcript);
```